# Handover letter to the new owner of our AWS enrollment feature

Welcome aboard. You are inheriting the code that issues enrollment links, the URLs that take a customer to Anthropic's Verification Portal to link their user profile to their Anthropic organization.

We run on Claude Platform on AWS, so examples built on `action_urls` don't match our code. Our request, with authentication left out, is this:

```http
POST /v1/user_profiles/uprof_011CZkZCu8hGbp5mYRQgUmz9/enrollment_url
anthropic-beta: user-profiles-2026-08-18
```

It carries no body. To find the callers, search the beta namespace of each SDK. The Go gateway uses `client.Beta.UserProfiles.NewEnrollmentURL()`, the Java backend `client.beta().userProfiles().createEnrollmentUrl()`, and the TypeScript admin tool `client.beta.userProfiles.createEnrollmentURL()`. If another team asks, C# has `client.Beta.UserProfiles.CreateEnrollmentUrl()`, PHP has `$client->beta->userProfiles->createEnrollmentURL()`, Rust has `client.beta().user_profiles().create_enrollment_url()` and Python has `client.beta.user_profiles.create_enrollment_url()`. From a terminal, the command is `ant beta:user-profiles create-enrollment-url`.

Two response fields matter, the same pair the Claude API's `action_urls` call returns. `url` looks like `https://portal.anthropic.com/enroll?enrollment_token=...`, and we forward it untouched. Please reject any change that parses it or builds one, as Anthropic can alter the format. `expires_at`, a timestamp such as `2026-03-15T11:00:00Z`, is when the link dies, about an hour after we create it.

That short life explains why links are generated when the customer clicks the button in our settings page. Someone will eventually propose putting them in the welcome email. An admin or owner who opens such a link too late sees **This invitation has expired** and is told to ask us for a new one, which means a second call on our side.